A developer who wants to know which terms apply before adding a Claude sign-in or Linked billing button to an application has two places to look first. One is their own agreement with Anthropic, such as the Commercial Terms of Service, and the other is Anthropic's Service Specific Terms. Prerelease software offered on that basis is called a Beta Service, and Claude Platform OAuth, the service behind both buttons, is one.